**Can I sort by update time but filter on creation date?**

*I want org-wide chats created this quarter, ordered by `updated_at`, from the Compliance API.*

Not in one query. For organization-wide chat list requests on Claude Enterprise (no `user_ids[]`), time filters must match the sort key:

- `updated_at.*` bounds go with `order_by=updated_at`.
- `created_at.*` bounds go with `order_by=created_at`, the default.

Cursors follow the same rule. They are opaque and bound to the sort key under which they were issued, so an `after_id` from a `created_at` walk is rejected with a 400 error on an `updated_at` walk, and the reverse fails too. If you run both orderings, keep a separate cursor for each.